An equity research analyst is asked for one slide showing how big an industry is today and how big it may become. She needs to know which pieces to collect.

This is a market sizing/TAM (total addressable market) slide. The Content Mapping Reference in the pitch-deck skill of Anthropic's Pitch Agent plugin (anthropics/financial-services) says it typically shows current market size with its year, growth rate as a CAGR (compound annual growth rate) with its period, a future projection with its target year, a source-by-source breakdown table, consensus/summary figures, and key takeaways. Each data point typically needs a source citation. The example column headers are:

```
Source | [Base Year] Size | CAGR | [Target Year] Projection
```

A specific template may vary, and its actual structure should always be followed.